**Before granting `complianceReviewItems.get`**

`complianceReviewItems.get` gives its holder the prompts and responses of flagged messages on Claude Models on Google Cloud (Anthropic managed), through `GET /v1/compliance/review/items/{id}` in the Safety Cases API. The access is not limited to one workspace: it spans every workspace in the organization. Google Cloud records these reads under the Data Access audit log type, and Data Access logs are off by default, so they must be turned on to capture the reads.